**Q: Our Claude apps gateway base policy restricts a built-in Claude Desktop tool. Can I re-allow it for one group in that group's `desktop` block?**

No. When `disabledBuiltinTools` or `builtinToolPolicy` appears in both the `match: {}` catch-all's `desktop` block and a role policy in `gateway.yaml`, the gateway keeps the base's restriction.

For `disabledBuiltinTools`, it uses the union of the two lists, so a role policy can add tools but can't remove any the base disabled. For `builtinToolPolicy`, a tool the base sets to any value other than `allow` keeps that value, even if the role policy sets `allow` for the same tool.

These two keys are exceptions to the usual behavior, in which a value set in the role policy replaces the base's value.